# Glossary: five thinking-related entries from Claude API releases, 2025

**Extended thinking.** A way of answering in which the model works through a problem in steps. Claude Sonnet 3.7, launched on February 24, 2025 and described then as Anthropic's most intelligent model yet, offered it as one of two ways to think in a single model. That model could respond near-instantly, or it could show its extended thinking step by step.

**Claude 4 models.** Claude Opus 4 and Claude Sonnet 4, both released on May 22, 2025 with extended thinking capabilities. The older Claude Opus 3 had its deprecation announced on June 30, 2025.

**`signature` field.** A field of the `thinking` block in the output. As of May 22, 2025, Claude 4 models by default returned a summary of the full thinking process, and the full thinking traveled in `signature` in encrypted form.

**Interleaved thinking.** A beta feature from May 22, 2025 that let Claude think in between tool calls. A request turned it on with a beta header, which is a header value that enables a beta feature. The value was `interleaved-thinking-2025-05-14`. The date inside that value is eight days earlier than the launch date.

**`top_p` with thinking on.** `top_p` is the nucleus sampling parameter of the Messages API. Starting May 22, 2025, a request with extended thinking enabled could give it a value between 0.95 and 1. A setting of 0.97 fell inside that range, and a setting of 0.9 fell outside it.